**Controlling what an agent saves to memory in the Claude API**

A research agent that reads long documents is better served by notes holding comparative findings and key figures than by copies of raw document contents. A developer building on the Claude API can ask for exactly that with a line in the system prompt, or more generally can tell the agent to write down only information relevant to a named topic in its memory system. This approach is called topical guidance, and it applies to the memory tool, `memory_20250818`, through which the agent stores persistent files under `/memories`.